**Closing a Claude Free, Pro or Max account for good**

Someone who wants to permanently remove a personal Claude account starts by signing in and clicking their name or initials at the lower left. The path from there runs through "Settings" to "Account," and it ends at the "Delete Account" button and the prompts that follow it. These steps also cover Free, Pro and Max accounts used with Claude Code. Paying subscribers on Pro or Max have to cancel first and let the subscription run out, and nobody should expect to undo the deletion afterward.